**Legacy zero data retention: adjusted CMEK attach steps**

Legacy zero data retention (Legacy ZDR) changes how a Claude Platform organization attaches a customer-managed encryption key (CMEK) to a workspace in the Claude Console. Having picked the workspace on the Data retention page, select **Standard data retention**, which makes **Encryption key** appear. Choose the key and click **Save**, then click **Accept** on the data retention terms. The attachment can't be undone.